**`api_keys` in the effective organization settings response**

`api_keys` is an array of objects in the `SettingRetrieveResponse` returned by the Claude Compliance API's `GET /v1/compliance/organizations/{organization_id}/settings`. It lists the Compliance API keys configured for the organization hierarchy. Entries are ordered by creation time ascending, so the earliest-created key comes first. Key secret values are never included.

```
api_keys: array of object
```